`POST /v1/webhooks/{id}/regenerate_signing_secret` regenerates a webhook's signing secret on Claude Platform on AWS, and it has an IAM action to itself: `RotateWebhookSecret`. `UpdateWebhook` is a different action, mapped to `POST /v1/webhooks/{id}`. The remaining webhook routes map as follows:

```text
POST   /v1/webhooks        CreateWebhook
GET    /v1/webhooks        ListWebhooks
GET    /v1/webhooks/{id}   GetWebhook
DELETE /v1/webhooks/{id}   DeleteWebhook
```